`extract_code_and_response` is a Python helper from the Claude Cookbook recipe "Using Haiku as a sub-agent" (March 13, 2024). It accepts a Claude response as a string and returns a pair: the code found between `<code>` tags, and the prose. The recipe applies it to the Claude Opus 5.5 answer, which was asked to include matplotlib code in those tags.

```python
def extract_code_and_response(response):
    start_tag = "<code>"
    end_tag = "</code>"
    start_index = response.find(start_tag)
    end_index = response.find(end_tag)
    if start_index != -1 and end_index != -1:
        code = response[start_index + len(start_tag) : end_index].strip()
        non_code_response = response[:start_index].strip()
        return code, non_code_response
    else:
        return None, response.strip()
```